**I'm new to the Compliance API. If someone makes an artifact in a Claude chat and puts it out for the public to see, what shows up in the activity feed?**

You will see an activity of type `claude_artifact_published` when you query `GET /v1/compliance/activities`. In general, this type means that a new version of an artifact was published. For an artifact that was created in a chat, the publish is the action that made it publicly viewable, so this is the record you are after. Be careful about applying that reading everywhere: for artifacts created outside a chat, the same activity type is recorded when the artifact is saved, including saves of private artifacts, so it does not imply public visibility there.